**Q: I always grab the first item of `response.content` as the tool call. A reviewer flagged it. Isn't the tool call always first?**

Your reviewer is right. A Claude Messages API response might contain text blocks before the `tool_use` block (the block that holds Claude's tool call), so its position isn't something to rely on. Search the content array by block type instead. In the Anthropic Python SDK, where `response` is the return value of `client.messages.create`:

```python
tool_use = next(block for block in response.content if block.type == "tool_use")
print(f"Tool: {tool_use.name}")
print(f"Input: {tool_use.input}")
```

From that block, `tool_use.name` tells you which tool to run, `tool_use.input` gives its arguments, and `tool_use.id` is the identifier you quote when returning the result.